When a Claude Enterprise organization wants an analysis of its team's Claude usage and has never changed the relevant setting, the first step is to enable the feature, because its default state is off. The feature in question is smart reports, available on Claude Enterprise plans, and the place to switch it on is the organization's settings.